The Desktop Extension Allowlist, when toggled off in a Claude Team or Enterprise organization, places no restriction on which desktop extensions users can access. Everyone in the organization can already reach the Desktop Extension directory and install the 10x Genomics extension themselves in the Claude Desktop App. An Organization Owner confirms the toggle's state under Admin settings > Connectors, on the "Desktop" tab.